An intern is asked to "make the results presentable" for a Claude-powered train-delay announcement writer and opens a blank `index.html` to loop over the scores.

For an eval built with the Claude API skill (`/claude-api build-eval`), a hand-rolled HTML index is the wrong move. The deliverable is a report produced by one of two builders in the skill's `shared/evals/report/` folder: `build-report.mjs`, the full viewer, or `build-report-lite.mjs`, the lighter one. Both read the same flow directory, `.claude/hillclimb/<flow>/`, and both write `trajectory/scores.tsv`.

Which one runs depends on what is on disk. The full builder is used only if it exists beside the lite one in the extracted skill directory, and it is usually absent. The intern runs the builder with `node` or `bun` and shares `report.html`.